`freshness_window` and `verified_against` are two of the `SKILL.md` frontmatter fields that the legal-builder-hub plugin in Anthropic's claude-for-legal repository asks skill authors to fill in. The first states how long the author's verification of bundled references is good for; the default is 6 months for regulatory or statutory content and 12 months for procedural or stylistic content. The second lists the URLs where the author verified, so a user can check them directly.

```yaml
freshness_window: 6 months
verified_against:
  - https://www.ecfr.gov/current/title-16/part-312
```